**Does the workspace rate limits endpoint only work against api.anthropic.com?**

No. List Workspace Rate Limits, a beta organization endpoint of the Claude API at `GET /v1/organizations/workspaces/{workspace_id}/rate_limits`, can also be called on Claude Platform on AWS and on Google Cloud (Anthropic managed). The path stays the same, but the base URL and authentication change:

- **Anthropic directly:** `https://api.anthropic.com`, with `Authorization: Bearer $ANTHROPIC_API_KEY`.
- **Claude Platform on AWS:** `https://aws-external-anthropic.$AWS_REGION.api.aws`, with requests signed using AWS SigV4.
- **Google Cloud (Anthropic managed):** `https://claude.googleapis.com` plus a project-specific prefix, with a bearer token from `gcloud auth application-default print-access-token`.

Pick the host and the credentials together, as a pair that matches the platform your organization uses.